**`FileChanged` versus `PostToolUse` with `Edit|Write` in Claude Code**

A `FileChanged` hook in Claude Code is the one to use for reformatting a specific file however it changes, including when a `Bash` command rewrites it. It differs from a `PostToolUse` hook with the `Edit|Write` matcher, which runs only after the file-editing tools `Edit` and `Write`. Hooks are shell commands that Claude Code runs at set points in its lifecycle, and the event you pick decides which changes your formatter sees.